**Q: Claude Code won't pass my file to a claude.ai connector. It says no file was sent. Did I miss an approval step?**

Read the rest of the message, because there are different cases. If it says `No file was sent: an organization policy doesn't allow sending files to claude.ai connectors` or `Your organization's settings don't allow sending files to connectors`, the cause is an organization policy that blocks Claude Code from sending files to claude.ai connectors. The block comes from your organization's settings and not from a missing approval. The approval case has separate wording, which begins `No file was sent: the first time that Claude Code sends a file to a connector`.